**I keep seeing project-artifact in Anthropic's plugin repo. What is it actually for?**

project-artifact is one of Anthropic's own plugins, kept under `plugins/project-artifact` in the claude-plugins-official repository on GitHub. It generates and publishes a living status page for a project that is too big to cover in one update. The README's examples are a migration, a launch and a research effort, and it extends this to anything with several workstreams tracked over time. "Living" means the page can be refreshed in later sessions as the project moves.